# Deciding who pays: `billing_policy` in the beta Messages API

The `billing_policy` body parameter of the beta Messages API declares which organization is billed for a request. Its `bill_to` field has two values, and the right one depends on who should pay and on how the request is sent.

| Situation | What to send |
|---|---|
| Your organization pays | Omit `billing_policy`, or send `"bill_to": "self"` |
| The customer behind a user profile pays | `"bill_to": "user_profile"`, with the profile named in the `anthropic-user-profile-id` header |
| The request is part of a Message Batch | Omit `billing_policy`, or send `"bill_to": "self"` |

**Your organization pays.** `self` is the default, so leaving the field out and sending `self` both bill you as usual.

**The customer pays.** Send this object:

```json
{"type": "billing_policy", "bill_to": "user_profile"}
```

The charge goes to the customer behind the profile named in `anthropic-user-profile-id`, not to your organization. Two conditions must hold: the customer has linked an Anthropic organization to the profile, and the customer has allowed your organization to bill it. If either is missing, the API rejects the request. It does not fall back to charging you.

**Batches.** Message Batches does not currently support billing the customer behind a user profile. A batched request that sets `"bill_to": "user_profile"` comes back with an `errored` result carrying an `invalid_request_error`. Nobody is billed for that request, and the other requests in the batch run as usual. Work that the customer must pay for therefore goes through `POST /v1/messages` directly.